An IT lead named Fatima is writing house rules for several teams that run Claude in their GitHub workflows, and she wants a short list of habits for handling credentials. The setup guide of the Claude Code Action gives authentication best practices that she can adopt. Workflows should always reference a secret, either `${{ secrets.ANTHROPIC_API_KEY }}` for an Anthropic API key or `${{ secrets.CLAUDE_CODE_OAUTH_TOKEN }}` for a Claude Code OAuth token. API keys and tokens should never be committed to version control. Both kinds of credential should be rotated regularly, which means replacing them with new ones. For organization-wide access, the guide advises using environment secrets. Fatima copies these four points into her teams' handbook.